`BetaTelemetryDestination` is what the Claude API's beta Update a Telemetry Destination endpoint returns with a 200 response. The object describes an organization's OpenTelemetry export target. It has `id`, `created_at`, `updated_at`, `display_name`, `endpoint_url`, `header_names`, `state`, `type` and `workspaces`. Its `traces` object holds `content_mode`, `enabled`, `endpoint_url` and `max_content_bytes`, and `delivery_health.traces` holds `last_error`, `last_error_at` and `last_success_at`.